`Fence.fence_payload`, defined in `commerce_common/fencing.py` of the anthropics/commerce-agents repository, processes third-party content returned by tools in the reference shopping and merchant agents. It NFKC-normalizes the text, removes invisible and control characters, and replaces fence markers, forged turn markers and special tokens. The content is then wrapped in the role's label and cut at `max_fenced_chars`. Every tool result from catalog, review, policy, order, metric, message or web content passes through it, because the executor's `_fenced` applies it to every handler.